Prompt text with spaces, commas or line breaks cannot be dropped as written into a `claude-cli://` link for Claude Code. Since the text sits inside the URL itself, it must be converted first: a space becomes `%20`, a comma `%2C`, and a line break `%0A`. Any URL encoder can produce this form, and a browser console offers it through `encodeURIComponent`. The result becomes the value of the deep link's `q` parameter, which pre-fills the prompt box.